Bukola Shah writes for a cycling retailer and has collected a jumble of search terms. Some come from people ready to buy, others from people learning to fix a bike. She can't tell which terms belong together or what kind of page each group deserves.

The `/keyword-cluster` command in the SearchFit SEO plugin for Claude Code is built for this sorting. It takes a comma-separated keyword list, such as "buy road bike, how to fix a flat tire, best commuter helmet". It groups the keywords by intent, meaning the purpose behind each search, and then maps them to content types. Bukola would get both the groupings and an indication of what kind of content suits them.